A hotel booking system has run on Java 8 for years, and its maintainers want Claude to draft replies to guest inquiries. They assume they must first migrate to a recent JDK, or else stand up a separate service on a newer runtime just for these calls.

Neither step is needed for the Anthropic Java SDK. The library requires Java 8 or later, and its Claude API calls are identical on every supported JDK. A line such as this one is written the same way on Java 8 as on JDK 25:

```java
Message message = client.messages().create(params);
```

Here `client` is an `AnthropicClient` and `params` is a `MessageCreateParams`. What can differ is the surrounding code in Anthropic's examples, which use JDK 25's bare `void main()` and `IO.println()`. The booking team adapts those with a class, `public static void main(String[] args)` and `System.out.println(...)`.